The getting-started component is one part of Meta Ads by Markifact, a Claude marketplace plugin for Facebook and Instagram ads. It teaches how to use the Markifact plugin in three areas: discovering and running marketing operations, selecting connections and accounts, and working with files. Its intended use is onboarding, or guidance on the plugin's workflow.